# How to turn off Claude Ship

Use this procedure to shut down Claude Ship, the set of GitHub pull request agents for Team and Enterprise organizations. It covers Claude Approvals and PR Steward, which are in public beta, and Code Review, which is generally available.

## Step 1: Turn off Claude Approvals

Claude Approvals checks pull requests against the approval policy in `.claude/approvals.yml`. It goes first because of how it generates charges. Approvals bills for classifier runs (a policy rule can name a classifier, such as `claude/code_review`) and also for any Code Reviews that a policy requests. A policy can request those billed reviews where Code Review is off.

Suppose an administrator disables Code Review and leaves Approvals running with a policy that asks for reviews. New pull requests can still receive reviews started by the policy, and the organization pays for them. Handling Approvals before Code Review avoids that gap.

## Step 2: Turn off PR Steward

PR Steward works on failing checks, merge conflicts, and review comments, and it pushes commits with its fixes. Turn it off second.

## Step 3: Turn off Code Review

Code Review posts inline findings ranked by severity. Turn it off last, once no approval policy remains that could start reviews.

## Step 4: Decide about the commands

The `/ship` and `/steward` commands remain on after all three agents are off. `/ship` runs in Claude Code and gives a developer a review and fixes locally on one of their own pull requests. Removing the two commands takes a separate action, so include it in the shutdown if members shouldn't keep using them.